An open source maintainer who accepts changes from many contributors has a worry. If a reviewer's configuration lives in the repository, a contributor might edit it in the same pull request and loosen the review.

The pull request review crew in anthropics/claude-quickstarts closes that path for its settings. It reads them from the base branch, so a pull request can't change the rules it's judged by. In this command the base is `origin/main`:

```bash
python /path/to/pipeline.py --repo . --base origin/main --head HEAD --setup thorough
```

Two more points affect whether the crew fits his project. It runs pytest only. And `--setup` picks one of six setups, such as `cheap` or `thorough`, with the project's `GUIDE.md` explaining when to pick each.